# How Zoom Webinar Scopes Are Named

The Zoom plugin in Anthropic's knowledge-work-plugins GitHub repository, located at `partner-built/zoom-plugin`, is a Claude plugin for planning, building and debugging Zoom integrations. Among its files is a granular OAuth scopes reference, `skills/oauth/references/granular-scopes.md`, which is drawn from https://developers.zoom.us/docs/integrations/oauth-scopes-granular/. A granular scope is an OAuth permission string tied to one kind of operation on one kind of resource. Under the Zoom Meeting heading, the reference has a Webinars table that pairs each webinar API endpoint with the scopes listed for it.

Webinar scopes take the form `webinar:<action>:<resource>`. The action is one of four words: `read`, `write`, `update` or `delete`. Most endpoints appear with three variants, namely the base scope, that scope followed by `:admin`, and that scope followed by `:master`. Reading one webinar therefore shows up as `webinar:read:webinar`, `webinar:read:webinar:admin` and `webinar:read:webinar:master`.

The four core endpoints illustrate all four actions on a single resource. The reference assigns `webinar:write:webinar` to Create a webinar, `webinar:read:webinar` to Get a webinar, `webinar:update:webinar` to Update a webinar, and `webinar:delete:webinar` to Delete a webinar. All four also carry `:admin` and `:master` forms.

Two neighbouring endpoints use different resource names. List webinars is paired with `webinar:read:list_webinars` rather than with the scope for getting one webinar. Update webinar status is paired with `webinar:update:status` rather than with the general update scope. Both of these are likewise listed with `:admin` and `:master` variants.